**I pressed ← to send my Claude Code conversation to the background, started typing my next thought, and it called the whole thing off. What happened?**

Your typing cancelled the switch, a protection added in Claude Code v2.1.219. Pressing `←` backgrounds the session and takes you to agent view, the research-preview screen for background sessions. If you type into the input while Claude Code is waiting to background the session, it cancels the switch and shows:

```
Backgrounding cancelled — you have unsent text in the input. Send it or clear it, then press ← again.
```

The purpose is to keep a typed draft from being lost. To continue, send the text or clear the input, then press `←` again.